Claude's vision capabilities, its means of working with images, underlie the PDF support feature on Claude Platform. Each page of a submitted PDF is processed as an image. One consequence is that PDF work does not escape the constraints of image work: whatever limitations and considerations apply to Claude's other vision tasks also apply when the input is a PDF document.